A ski resort's operations dashboard asks an agent to summarise lift-maintenance notes, and the live panel often starts partway through the answer. The developer added a retry button, but the missing lines never come back through the stream.

The cause is the order of calls. The SSE (server-sent events) stream of a Claude Managed Agents session delivers only events that occur after the stream opens, so anything that happens between sending and opening is absent from it. The order to follow is stream-first: open the stream, then send the user message. In the Java SDK, under the `client.beta()` namespace, with `client` as the Anthropic client and `session` as an existing session:

```java
try (var stream = client.beta().sessions().events().streamStreaming(session.id())) {
    client.beta().sessions().events().send(session.id(), EventSendParams.builder()
        .addEvent(BetaManagedAgentsUserMessageEventParams.builder()
            .addTextContent("Summarise today's lift-maintenance notes")
            .build())
        .build());
    // read events from stream here
}
```

Iterating `stream` directly in a for-each loop needs Java SDK 3.3.0 or later.